**Announcing an AI use policy more than once**

Staff should hear about a new AI use policy several times: in a note on invitation day, at the next all-staff meeting, from their managers, and through a pinned copy somewhere they already look. The note carries the policy link, the instruction to use the organization's Claude account in place of personal AI tools, a "you said, we decided" paragraph on staff input, the policy owner and the support route. Only organizations with the Claude for Nonprofits plugin on keep the suggestion to ask Claude "can I use Claude for this?". This plan comes from Claude Academy's nonprofit tutorial.